All three `egress.mode` values in `cma-values.yaml` let the sandboxes of self-hosted Claude Managed Agents on Kubernetes reach your servers and the dispatcher, the component that gives each session its own sandbox pod. They differ in what else is reachable:

* `closed`: no DNS server, and commands such as `pip install` or `curl` to a website fail.
* `gateway`: the hosts that you list, through the egress gateway.
* `publicInternet`: a DNS server and the public internet, so sandbox code can send out any data that it can read.